A `github_repository` resource added to a Claude Managed Agents session that is already running does not get scanned for skills. The platform looks through a mounted repository's root `.claude/skills` directory just once, at session start, and a repository attached afterward has missed that scan. For its skills to be discovered and offered to the agent, the repository has to be mounted when the session starts.